**Q: I was just accepted as an MCP Member. What's expected of me now, and is there a public members page my name will show up on?**

The Model Context Protocol project gives Members three duties. Respond to the issues and pull requests that are assigned to you, help onboard new contributors when you are able to, and follow the project's Code of Conduct. As for your name, the project publishes no separate list of Members. The roster is the set of member lists kept in the `modelcontextprotocol/access` repository on GitHub, so that is the place to check who holds the role. `MAINTAINERS.md` is a different thing: it is where Maintainers are listed.